The Swagger Contract Testing plugin, an assistant for PactFlow and Pact contract testing, appears in the Claude marketplace under three categories: Engineering, APIs and Code. Its developer tier is Verified. In the marketplace's wording, "Verified plugins come from developers whose identity Anthropic has verified," so the label is a statement about the identity of the developer behind the plugin.